**I've deployed the managed settings file that's supposed to force our organization sign-in in Claude Code. How do I prove it works?**

Find a developer who has never signed in to your Enterprise Admin Console organization, or have one run `claude auth logout`, and ask them to run `claude`. When the requirement is working, Claude Code exits after printing this message:

```text
This computer's managed settings require a sign-in to Anthropic
```

If Claude Code starts normally instead, check two things. The Claude Code version on that computer must be 2.1.336 or later, and developers' accounts must be able to read the managed settings file.